**My Zoom API logs show some 401s and some 429s. What does each one mean, and where do I look first?**

They have different causes. The Zoom plugin's `build-zoom-rest-api-app` skill attributes a "401 Unauthorized" response from the Zoom REST API to an expired token or to wrong scopes, so check whether the access token is still valid and whether it carries the scopes that the call needs. The skill routes this case to `concepts/authentication-flows.md`. For "429 Too Many Requests", which concerns rate limiting, it says to check the response headers for the reset time, and it points to `concepts/rate-limiting-strategy.md` for more detail.